`session_id` holds an opaque conversation identifier in the Inference hooks prompt frame, when one exists. Its type is string or null. The prompt frame is the body Anthropic sends to a Claude Enterprise organization's AI security server before inference, and Inference hooks are exclusive to Claude Enterprise. Don't parse the value. With Claude Code, it is a best-effort session identifier that the client asserts.